A developer's nightly reporting script crashes while adding up how many research sessions staff ran in Claude. Most rows hold a number, but a few come back empty and the sum fails.

His script calls the Claude Enterprise Admin API (Enterprise plans only) at `GET /v1/organizations/analytics/users` and reads `distinct_session_count` from the `science_metrics` object. That field is the number of distinct Claude Science sessions, and it is null on aggregated rows where a distinct count can't be computed. The null says the count is unavailable for that row, so his code should check for it before doing arithmetic instead of treating it as zero sessions. Use of the Claude Science plugin in Claude adds to session counts, so this field continues to reflect activity now that the standalone desktop app has closed.